One generic retry loop won't suit every failure of the Claude Tag API (beta, Claude Enterprise only), so branch on the HTTP status. A fixed pause, read in seconds from `retry-after`, belongs to `429`. Fetching the resource afresh before deciding whether to send the change again belongs to `409` when the response has no error code. Exponential backoff with an identical request and a limited number of tries belongs to `503`, and to `500` as well. Keep two kinds of call out of that backoff branch: Claude Tag Bundle creation, and anything for a Bundle's plugins or repositories.